Two organizations, not one, are needed when a company wants Claude API access that is ready for protected health information (PHI) alongside general-purpose access. One organization carries the HIPAA configuration and the other serves the general-purpose work. The split is required because HIPAA readiness, which rests on a signed Business Associate Agreement (BAA) with Anthropic, is enforced at the organization level, and an administrator can't disable it after it has been enabled.